**Keeping, clearing or blanking an environment's descriptive text**

Three outcomes are possible for an environment's existing text when the environment is updated through the Claude API without new wording. The text stays as it was when the field is omitted, it becomes null when the body sends null, and it becomes an empty string when the body sends `""`. For example, this body clears it to null:

```json
{"description": null}
```

The field is `description`, limited to a length of 1024, in the beta Update Environment method.